**Cheaper or shorter? Matching the goal to the control**

"Spend less" and "say less" are different goals, and Claude Opus 5 has a different control for each. For lower token cost and faster responses, the main lever is the effort parameter, which sets the amount of thinking; `low` or `medium` fits any workload where quality stays acceptable. For a shorter visible answer, the tool is the prompt, which should ask for brevity directly. Using effort for the second goal is unreliable, since reduced thinking does not dependably produce a briefer reply.